**Q: I'm a solo practitioner with nobody above me. Am I right that the commercial-legal setup won't make me invent an approval chain?**

That's right. For a solo practitioner or a small firm without a hierarchy, the cold-start-interview skill of the Commercial Counsel plugin (anthropics/claude-for-legal) tells Claude to skip or reframe the internal escalation chain. In place of "who approves above your threshold," the question becomes "when do you call in outside counsel or a colleague for a second opinion." Escalation in that setting maps to "consult" and not to "route for approval." The `## Escalation` table in your practice profile, the file the interview writes about your practice, shows consult triggers, meaning the situations in which you bring someone in, instead of internal approval levels.